Before scheduling any work, the engineering manager of a dental supply distributor has two questions about automating the list of sites that Claude may or may not reach: does the company qualify, and is the interface generally available yet?

The feature in question is managing a Bundle's domain entries, the allow and block rules for requests, through the Claude Tag API. That API is available to Claude Enterprise organizations only, so the distributor qualifies only if it is one. Its status is beta, and the beta header value is:

```text
experimental-claude-tag-2026-10-21
```

Requests to the domain endpoints go to URLs beginning with `https://api.anthropic.com/v1/organizations/claude_tag/bundles/{bundle_id}`, and they carry an Enterprise Admin API key along with the Claude Tag API headers. The project plan therefore needs that kind of key as well.